Someone at a print shop pasted a single public key into the job-queue MCP server months ago, and the new maintainer wants to know where verification keys really come from. With self-hosted Claude Managed Agents, the operator publishes a key set, and receivers (MCP servers or gateways) check the server's signed agent tokens against it.

The key set lives at `<issuer>/.well-known/jwks.json`. For the issuer `https://agents.example.com`, that is:

```
https://agents.example.com/.well-known/jwks.json
```

One setting changes this. If the Managed Agents server sets `jwks_uri`, the key set is at that URL instead, so the maintainer should ask whether it is set.

To pick a key from the set, read `kid` from the token's header and use the key whose ID matches it. When that key is an RSA key, the algorithm is `RS256`.